Whatever a Claude Managed Agents agent writes to the directory `/mnt/session/outputs/` during a session can be enumerated from your own Python code. You need two values: the session's ID and the beta string `managed-agents-2026-04-01`. Give them to `client.beta.files.list` as `scope_id` and `betas`, then read `files.data`. Files you mounted into the session appear in the same list.

```python
files = client.beta.files.list(
    scope_id=session.id,
    betas=["managed-agents-2026-04-01"],
)
entries = files.data
print(len(entries))
```